**Does a scheduled task remember earlier runs?**

*I figured my weekly report task in Claude would pick up where last Friday's run left off, so I kept the prompt to one line. Was that wrong?*

That assumption doesn't hold. Every run of a Claude scheduled task starts fresh, as its own session, so the task's instructions need to contain everything it depends on. A one-line prompt such as "do the weekly report" leaves out too much. Write down which data to compile, which connected tool it comes from, what period to cover, and what format you want. To expand the prompt, select **Scheduled** in the left sidebar or under **Explore**, or go to claude.ai/scheduled-task, then open the task and edit its instructions.